# Worked example: a finance reviewer role on a Claude Enterprise plan

A controller at a company on a Claude Enterprise plan wants to check invoices, see who holds a seat, and look at usage analytics, without becoming an Owner. A custom role handles this through admin permissions, which open specific administrative areas to members whose role is set to "Custom." An Owner creates the role under Organization settings > Roles, sets levels on the Permissions tab, assigns the role to the controller's group, and sets the controller's role to "Custom."

**Billing: Can view.** This one permission opens two pages in organization settings. The Billing page shows the plan, seats, addresses, and invoices. The Usage page shows spend limits, credits, and extra usage. Either View or Manage opens both pages, and View keeps the controls read-only.

**User Management: Can view.** The Members page depends on this permission. At the View level the controller can read the page but can't add, edit, or remove anyone.

**Analytics: Can view.** The controller won't find analytics among the organization settings pages, because it opens from Analytics in the user menu. Analytics has no "Can manage" level, and its "Can view" level isn't read-only: where surveys are available, the member can create, close, and delete them and export responses with each respondent's email, and where smart reports are on, the member can create, share, and delete those. The Owner should weigh this before granting it.

**Everything else: No access.** The controller's organization settings list only the sections that these permissions cover. Groups, Roles, and Data and privacy don't appear at all, provided no other custom role of the controller's grants the permission behind them.